**Q: A supplier has breached our contract and I want to send a notice. I've installed the Litigation Counsel plugin from Anthropic's claude-for-legal repository but have never used it. Where do I start?**

A: Start with the intake command, which is step one of the `litigation-legal` plugin's demand-letter workflow:

```
/litigation-legal:demand-intake [title]
```

It runs an adaptive intake and writes `intake.md`, the file that holds context gathering, strategy, leverage and privilege filters. That file sits in the letter's own folder, `demand-letters/[slug]/`, where the slug is an identifier such as `breach-supplier-2026-04`. Drafting the letter is a separate, second step, handled by `/litigation-legal:demand-draft [slug]`.